Snow is forecast, and a school-bus contractor's developer has to confirm that last night's route-planning runs all wrapped up. The plan so far is to write a throwaway script that gathers run IDs from application logs and checks them one at a time.

For agents on Claude Managed Agents (beta), the Claude Console already has this overview. The Sessions page at `platform.claude.com/sessions` lists every session in the workspace. Each entry shows the session's status, agent, token usage, cost, creator, and creation time, so last night's runs can be picked out by creation time and agent, and their status read directly.

If one entry looks wrong, select it to open the session viewer, where you can inspect what the agent did without writing code. The viewer is accessible only to Developers and Admins.